# Design note: rolling out Claude Code to a team on Claude Models on Google Cloud (Anthropic managed)

**Goal.** Every developer's Claude Code (v2.1.307 or later) sends model requests to the Claude API that Anthropic runs through our Google Cloud project, and model changes happen when we choose.

**Configuration.** The three provider variables, which an individual would keep in `~/.claude/settings.json`, go into a managed settings file on each developer's machine.

**Access.** The `roles/claude.user` IAM role is needed by each account that runs Claude Code, so we grant it on the project to every developer.

**Credentials.** Each developer runs `gcloud auth application-default login` on their own machine to create Application Default Credentials.

**Model pinning.** Without pinned model IDs, a Claude Code update can move the whole team to a newer model at once. To prevent that, four more variables join the same `env` block:

```json
{
  "env": {
    "CLAUDE_CODE_USE_ANTHROPIC_GOOGLE_CLOUD": "1",
    "ANTHROPIC_GOOGLE_CLOUD_PROJECT": "my-project-id",
    "ANTHROPIC_GOOGLE_CLOUD_WORKSPACE_ID": "wrkspc_01ABCDEFGHIJKLMN",
    "ANTHROPIC_DEFAULT_OPUS_MODEL": "claude-opus-5-5",
    "ANTHROPIC_DEFAULT_SONNET_MODEL": "claude-sonnet-5-5",
    "ANTHROPIC_DEFAULT_FABLE_MODEL": "claude-fable-5-1",
    "ANTHROPIC_DEFAULT_HAIKU_MODEL": "claude-haiku-4-5-20251001"
  }
}
```

All IDs above are examples. The project ID and workspace ID are replaced with ours, and the model values are replaced with whichever Claude API model IDs we select.

**Division of work.** The administrator distributes the managed settings file and grants the role. The sign-in command is the step that remains with each developer.